What was not checked, and why, gets its own closing section (the ninth) in the validation write-up for a panel of miniprotein binder designs, just after section 8 on candidates set aside and the reasons. The opening section presents binding evidence beyond the objective, placing the controls' numbers next to those of the designs. Sections 2 to 7 cover, in order, function or blocker activity, specificity and species cross-reactivity, robustness, native context, developability per design, and interface metrics. This nine-section document is the dossier of the binder-gauntlet skill in Anthropic's anthropics/life-sciences repository.